**Typos in the Claude Code `/` command menu**

A typo in a slash command name causes Claude Code to highlight nothing in the `/` command menu. The close matches are still listed, and you can choose one with `Tab` or the arrow keys. `Enter` does not pick a close match for you: it submits the text as you typed it, and Claude Code reports "Unknown command". Select the intended command from the list, or correct the spelling, before you submit.